**250K+ claims: how is the healthcare fraud-detection skill meant to scale?**

For small corpora, the fraud-detection skill in Anthropic's anthropics/healthcare repository works in memory: `loadCorpus` loads the claims and the detectors iterate over an array.

Its documented scale path for 250K+ claims runs the detectors as DuckDB joins instead. Claims stay in-table, and each `dNN-*.js` detector file issues a statement of this form:

```sql
CREATE TABLE findings_dNN AS SELECT … FROM claims JOIN <ref>
```

On that path, the adjudicate and synthesize agents query per NPI on demand instead of receiving the full sweep. The reference tables are already in place for those joins.